**What's the difference between `uprof_` and `ocon_` IDs?**

*New to Claude Platform OAuth linked billing. I have two IDs stored per customer and can't remember which is which.*

They identify two separate records in linked billing, which is in beta. The `uprof_…` value is the user profile ID. A user profile represents the customer inside your own organization, and you, the app owner, created it in order to link them. The `ocon_…` value is the `connection_id`. A connection comes into being when the customer links, and it is the record that ties the customer's Claude organization to your user profile for them.

So the profile is something you made beforehand, and the connection is the result of linking. Keep both IDs, since you use them to manage the customer afterward.